A pet-name generator has a wrapper function that sometimes passes a location argument to Claude and sometimes leaves it out. A new maintainer wants a short comment explaining which location a given call ends up with.

On Claude Platform on AWS, the inference geography (where the model processes the request) is chosen in this order:

1. The request's `inference_geo` value, when it is set.
2. The workspace's `default_inference_geo`, when the request omits the parameter and a default is configured.
3. `global`, when neither is present.

To know what the bare calls do, the maintainer checks whether the workspace has a default. The result affects cost, since US carries a 1.1x multiplier and Global uses standard pricing. A second workspace-level control, `allowed_inference_geos`, is available on this platform too. Only Claude 4.6 and later models accept `inference_geo`; earlier ones return a 400 error.